While chasing a flaky build, Mei wants Claude Code to show more detail on screen, and she would rather not open a JSON file in the middle of debugging.

The `/config` command in Claude Code's terminal interface handles this. She runs `/config`, opens the **Config** tab, and selects the option she wants to change. Claude Code saves the choice for her. The tab lists a short set of personal options such as theme, editor mode, and verbose output. It doesn't list every settings key, so a key that is missing from the menu has to be changed another way, such as by editing a settings file.

Since Mei already knows which option she needs, she can skip the menu and pass `key=value` directly:

```
/config verbose=true
```